**Q: Claude reported this in Claude Code and I can't tell what went wrong. What is "300s"?**

```plaintext
MCP server "rooms" tool "install_on_tablets" sent no response or progress for 300s; aborting.
```

This is the error message Claude gets when an MCP tool reaches Claude Code's idle timeout, the limit on how long a tool can go without sending a result or a progress update. `300s` means 300 seconds, or five minutes, which is the default when Claude Code connects to the server at a URL over HTTP.

The message names the server (`rooms`) and the tool (`install_on_tablets`) that went quiet, and it says that Claude Code ended the call. To prevent it, make the tool send progress updates, short messages saying how far along it is, until its work is done.